**`organization_address_updated`**

The activity type `organization_address_updated`, returned by `GET /v1/compliance/activities` in Anthropic's Compliance API, records that the organization's billing or shipping address was updated. Four flags show which parts changed: `billing_address_updated`, `billing_name_updated`, `shipping_address_updated` and `shipping_name_updated`. Each is optional and holds a boolean or null.

```json
{
  "type": "organization_address_updated",
  "billing_address_updated": true,
  "billing_name_updated": false,
  "shipping_address_updated": false,
  "shipping_name_updated": false
}
```

Other fields of the record, including `actor`, are not shown.